**Do I still need `client.beta.messages.create` and a `betas` list to let Claude Opus 5.6 operate a desktop?**

No. On the Claude API, computer use with Claude Opus 5.6 runs through the `computer_toolset_20260801` toolset, and the request is an ordinary `client.messages.create` call. Remove the beta header that the earlier tool version needed, such as `computer-use-2025-11-24`. The toolset entry holds only its type: leave out `name` and the display dimensions (`display_width_px`, `display_height_px`). In the Python SDK:

```python
client.messages.create(
    model="claude-opus-5-6",
    max_tokens=4096,
    tools=[{"type": "computer_toolset_20260801"}],
    messages=[{"role": "user", "content": "Open the display settings."}],
)
```

The toolset is required on Claude Opus 5.6, because earlier computer use versions such as `computer_20251124` return a 400 error.